**Q: I start a long task in the Claude Code VS Code extension, switch to my browser, and miss it when Claude is waiting on me. Is there a desktop alert?**

There is, but you have to enable it. Turn on `claudeCode.systemNotifications`, which defaults to `false`. Your operating system then notifies you when Claude finishes or needs your answer while you're in another window.

Two conditions apply. The extension must be v2.1.354 or later, and the **New Look** setting (`claudeCode.newLook`, which switches the design of the chat panel and sessions list) must be on. Changing New Look requires a window reload, so run **Developer: Reload Window** from the Command Palette after enabling it.